**Getting a full review again after several pushes**

*We've pushed a bunch of times and the automatic Claude reviews now only look at the latest changes. Before merging I'd love one thorough pass over everything. How do I force that?*

Post this as a new top-level comment on the pull request:

```text
@claude review
```

Claude Code Review then covers the whole pull request again. That review reports the kinds of findings an automatically started re-review leaves out: findings on code that hasn't changed since the last review, nits (minor issues), and pre-existing bugs that were there before the pull request. You need write, maintain, or admin permission on the repository, and the pull request must be open. If a review is already running on the latest commit, wait for it to finish first.